Keeping a long system prompt cached for a full hour, rather than the default 5 minutes, takes a specific request shape in TypeScript with `@anthropic-ai/sdk`. The instructions go into a text block inside a `system` array, and the Claude API prompt caching marker goes on that same block with the lifetime spelled out. The setting that does the work is `cache_control: { type: "ephemeral", ttl: "1h" }`.

```typescript
await client.messages.create({
  model: "claude-opus-5-6",
  max_tokens: 16000,
  system: [{
    type: "text",
    text: "You are an expert on this large document...",
    cache_control: { type: "ephemeral", ttl: "1h" }, // 1 hour
  }],
  messages: [{ role: "user", content: "Summarize the key points" }],
});
```